**Q: My Claude agent already calls tools fine. What would I gain by adding extended thinking, and is there a downside?**

Mostly visibility. Extended thinking shows Claude's step-by-step reasoning before its final answer. Combined with tool use on the Claude API, it lets you see how Claude decides between calling a tool and relying on internal knowledge, how it works through multi-step tasks with several tool calls, and how it interprets tool results and builds them into its response.

The downside is that using both together can increase token usage and response time. You also have to pass thinking blocks back unchanged with each tool result.

On Claude Sonnet 5.5, set `thinking={"type": "adaptive", "display": "summarized"}` to read a summary of the reasoning; the default `"omitted"` returns empty thinking text.